Organization-wide limits for the Claude Messages API and its supporting resources can be fetched from a single endpoint. The response is not a full inventory of every limit on the platform, since limits for other products, Claude Managed Agents among them, are left out. A tool that needs the Messages API numbers calls the Rate Limits API, part of the Admin API, at `/v1/organizations/rate_limits`.